**Turning skill scanning off in Claude Desktop on 3P**

Skill scanning in Claude Desktop on third-party (3P) changes some characters in the text files of skills and plugins that get **Pass** or **Caution**, and the app keeps no copy of the originals. Switching scanning off doesn't bring those original files back. What it does allow is a fresh upload: while scanning is off, a user can upload their own copy of the skill or plugin again, and Claude Desktop saves that copy unchanged.